**Q: Suppose the calculator script errors out partway through drafting my protocol. Where does the enrollment number come from then?**

Anthropic's clinical-trial-protocol skill (life-sciences repository) tells Claude to switch to a pattern-based approach when `scripts/sample_size_calculator.py` fails: it looks at the similar trials found in the Step 1 research and uses their enrollment numbers. Claude must also add a prominent disclaimer, worded as follows:

"Sample size calculation could not be performed. Enrollment target based on similar trials: [NCT numbers]. Requires biostatistician review and validation."

The `[NCT numbers]` placeholder is filled with the identifiers of the trials used. The resulting target is borrowed from comparable studies, not calculated, and the disclaimer states that a biostatistician has to review and validate it.